The token address at a tile importer sits on a private network, on a different host from the issuer, and ends in `?realm=agents`. Stock-checking agents are supposed to start using it on Monday.

That address fails two requirements for workload authorization grants, the JWTs that a self-hosted Claude Managed Agents deployment trades for access tokens. The authorization server publishes RFC 8414 or OpenID Connect metadata, served without a redirect, which contains:

- the exact `issuer`
- the JWT bearer grant type (RFC 7523) in `grant_types_supported`
- a `token_endpoint` that uses `https` and has no query

A token endpoint on a private address must also have the same host as the issuer URL. The importer drops the query and moves the endpoint, so the two fields look like this:

```json
{
  "issuer": "https://id.tiles.example",
  "token_endpoint": "https://id.tiles.example/token"
}
```